**Four wrong assumptions about adding an MCP server mid-conversation (Claude Messages API, beta)**

An MCP connector server can join a conversation late through a system message that contains a `tool_addition` block. These assumptions break that setup.

**"One beta header is enough."** Two are required: `inline-tools-2026-09-15` and an `mcp-client` header. Both also go on every request that continues the conversation.

**"Sending both `mcp-client` versions is safer."** Pick a single one, `mcp-client-2026-09-15` or `mcp-client-2026-11-21`, and confirm that your platform accepts it.

**"The block that adds the server carries its address."** A `tool_addition` block never contains a URL or a token. It refers to the server by `mcp_server_name`, and the connection details live in the request's `mcp_servers` list:

```json
{
  "type": "url",
  "url": "https://mcp.example.com/calendar",
  "name": "calendar",
  "authorization_token": "YOUR_TOKEN"
}
```

Attaching the server late does not change which data retention terms apply: a request that uses the MCP connector stays under the connector's terms.

**"`content[0]` is Claude's answer."** The response opens with `mcp_tool_listing` blocks, one per server whose tool list the API fetched. Python SDK code should look at each block's `type`:

```python
for block in response.content:
    match block.type:
        case "mcp_tool_listing":
            print(block.mcp_server_name, [tool.name for tool in block.tools])
        case "text":
            print(block.text)
```

The first case prints the server's name with the names of its tools, and the second prints the model's reply.